**Invalid thinking block signature after an alias change**

An error saying that a thinking block's signature is invalid is a `400` the provider can return on models with preserved thinking after an administrator routes a model alias in the LLM gateway to a different model. A Claude Desktop on 3P conversation that began before the change sends the earlier model's thinking blocks to the new one. In versions before Claude Desktop 19.28495.1, a conversation that a user reopens after the change omits those blocks, provided the gateway's responses name the model behind the alias.